# Recipe: pass freshly fetched facts to a running agent

**Goal.** Your Python application looks something up after a Claude Managed Agents (beta) session has started, and the agent should have it as system-level guidance.

**Requirements.** You need an SDK `client`, an existing `session`, and an agent whose model supports `system.message`. Runtime context is one of the intended uses of that event, along with persona changes and revised constraints.

**Step 1: build the event.** Set `type` to `"system.message"` and put the text in `content`, a list of `{"type": "text", "text": "..."}` items. The list takes from 1 to 1,000 text items, so several facts can travel in a single event. C# and Go name the field `Content`.

**Step 2: send it.** No special method is involved. You call `client.beta.sessions.events.send`, which also sends other session events such as `user.message`. This example, for a travel-planning agent, passes a timezone and a second fact:

```python
client.beta.sessions.events.send(
    session.id,
    events=[
        {
            "type": "system.message",
            "content": [
                {
                    "type": "text",
                    "text": "The user's current timezone is America/New_York.",
                },
                {
                    "type": "text",
                    "text": "The user's home airport is JFK.",
                },
            ],
        },
    ],
)
```

**Step 3: mind a paused session.** The request above contains the system message alone, which doesn't work while the session is idle with the stop reason `requires_action`, meaning that tool events are pending. In that state, list a tool result event first and let the `system.message` trail it in the same `events` array. If the session has async tools, it can also accept a `user.message` with the `system.message` after it.